**Keeping credentials away from sandboxed shell commands**

By default, a shell command running in Claude Code's sandbox could still open `~/.ssh` or `~/.aws/credentials`, since `permissions.deny` covers Claude's file tools. Shutting that route means listing the paths, as in `{ "path": "~/.ssh", "mode": "deny" }` under `files`. Secrets held in environment variables are listed under `envVars`, as in `{ "name": "GITHUB_TOKEN", "mode": "deny" }`, which removes them from the environment of each sandboxed command. Both lists make up the sandbox `credentials` block described in Anthropic's "The AI-native SDLC playbook".